An advertiser who wants spend, clicks and conversions in one Claude chat, viewed by platform, campaign, ad set or individual ad, can get those figures from Windsor.ai for Paid Media. The plugin's claude.com marketplace listing adds two more metrics, CPA (cost per acquisition) and ROAS (return on ad spend), and qualifies them with the words "where reported".